**Typing the fields of a code execution result**

*I'm defining types for Claude API responses and marked `stdout` as required on everything inside `code_execution_tool_result`. A reviewer flagged it. Why?*

Your reviewer is right, because one kind of result has no `stdout` field. A `code_execution_tool_result` block carries output from code execution, and it can hold an `encrypted_code_execution_result`. That result has `encrypted_stdout` in place of `stdout`. Model it as its own variant, and check which kind of result you have before reading either field. These blocks are possible when another tool in the request lists code execution in its `allowed_callers`, as `web_search_20260209` and later do by default.